A team that wants to work out its return on investment from Claude Code can start from existing material: Docker Compose configurations that are ready to use, Prometheus and OpenTelemetry setups, and productivity report templates that integrate with tools such as Linear. Guidance on setting up telemetry, analyzing cost, tracking productivity metrics and automating reports comes with them. All of this is in the Claude Code ROI Measurement Guide, hosted at https://github.com/anthropics/claude-code-monitoring-guide.